Two roommates study differently. Luis needs practice writing out full answers under a grader's eye, while Hana wants quick recall reps on rules before her morning class.

The `session` skill in the law-student plugin of Anthropic's claude-for-legal repository has a flag for each of them. With `--essay`, it loads the `bar-prep-questions` skill, runs N essay prompts and grades them by the essay-mode rubric. With `--flashcards`, it loads the `flashcards` skill and runs N cards in `--drill` mode. In both cases N is the number given after the subject.

Luis would run:

```
/law-student:session Contracts 5 --essay
```

Hana would run:

```
/law-student:session Contracts 5 --flashcards
```

The flag decides which of the two other skills gets loaded and what kind of item makes up the session.